**Skill scope from a subdirectory in Claude Code**

Skill scope, meaning the set of on-demand skills Claude Code can choose from, depends on the directory where you start Claude. Launching from a subdirectory such as `packages/api/` brings in that directory's skills, the skills of every parent up to the repository root, and user-level and enterprise-level skills. The `--add-dir` flag extends the set: the added sibling directory's skills load as well.

```bash
claude --add-dir ../shared
```